**`MODEL_NAME` and the client in the contextual retrieval guide**

`MODEL_NAME` is defined up front in the Claude Cookbook guide "Enhancing RAG with contextual retrieval" (published September 13, 2024), where it is set to `claude-haiku-4-5`. Declaring it early makes the model easier to change as new models are released. The Python guide then initializes the Anthropic client that generates contextual descriptions for document chunks.

```python
MODEL_NAME = "claude-haiku-4-5"

import os
import anthropic

client = anthropic.Anthropic(
    # This is the default and can be omitted
    api_key=os.getenv("ANTHROPIC_API_KEY"),
)
```